An assistant turn on the Claude API can span several requests. All the requests in a tool loop count as a single turn: Anthropic's inventory agent example makes three of them for one question, looking up product `MUG-7`, then supplier `SUP-2`, then answering. Within that turn, `claude-opus-5-6` with adaptive thinking reasons again after each tool result. That repeated reasoning between results is known as interleaved thinking.